**Q: With other LLM services I leave the output limit off and let it default. Which fields does the Claude API actually insist on?**

Three are required, and the output limit is among them:

- `model`, a valid model ID
- `max_tokens`, a positive integer
- `messages`, an array with at least one entry

Omit any of them and the API returns 400 `invalid_request_error`. Presence alone isn't enough, either. An empty `messages` array gets the same 400, and so does a value of the wrong type, such as a string where an integer is expected:

```
"max_tokens": "1024"   rejected, a string
"max_tokens": 1024     an integer
```

A body that is malformed JSON also fails with this error. It is not retryable, so validate the structure before sending.